Forty counterparties need to be contacted after an acquisition, and a commercial counsel wants to separate the approvals the deal documents demand from those that would simply be good to have. She also needs to show how far each conversation has gone.

The integration-management skill, in the corporate-legal plugin of Anthropic's anthropics/claude-for-legal repository, keeps two lists in its tracker: `required_consents` and `desired_consents`. A consent is marked `required_consent: true` when it is named in the Required Consents schedule of the purchase agreement (PA), and only those consents carry a PA deadline:

```yaml
  required_consent: true        # true = named in PA Required Consents schedule
  pa_deadline: "[YYYY-MM-DD]"   # only for required_consent: true
  status: "[not_started / outreach_sent / in_negotiation / obtained / waived / refused]"
```

The schedule therefore settles which of her forty entries have a PA deadline, and the six status values record progress on each.